**Invoice total and "Amount due" don't match on our Claude API bill. Which one do we pay?**

Pay the "Amount due". On a Claude API invoice, that figure is the invoice total minus any applied balance, which is an existing balance on your account that was automatically applied to the invoice. The two numbers differ when such a balance is present. If the total is $250 and $30 of account credit was applied, the amount due is $220. That is what your payment method is charged, or what you send if your organization pays by bank transfer. For a transfer, the payment has to match the invoice amount exactly.